Most participants in a town library's summer reading challenge are individuals, and the librarian worries that logging in with a Claude account will stall on a question about which company they belong to.

Signing in with Claude (a Beta Service) skips that question under two conditions: the request contains only sign-in scopes (`openid`, `email`, `profile`, `offline_access`), and it has no `connection_type` parameter. Such a request needs no organization, so the approval page doesn't ask the reader to select one. Any other request, a Linked billing request for example, needs one of the person's Claude organizations.

The library's developer should send something like `openid profile` as `scope` and omit `connection_type`. One app setting also deserves a look: **Who can link** can still limit sign-in to members of the app owner's organization, which would shut out the public.